A person on the Free plan can talk to Claude out loud, and so can a subscriber on Pro, Max, Team, or Enterprise, because no plan is excluded. A phone is the device that gives the best experience, through the Claude Mobile app for iOS or Android, though Claude Desktop and the web also work. The feature in question is called voice mode, and it carries beta status.